**How do I stop Claude from driving the iOS Simulator in the Claude Code desktop app?**

*Our mobile devs still need the simulator pane for hands-on testing. I only want Claude kept away from it, and I don't want someone flipping it back on in preferences.*

Deploy `disableMobileSimulatorTools`. It blocks the tools Claude uses for the desktop app's iOS Simulator pane and leaves the pane itself available, so your developers can keep operating it by hand. No one is able to re-enable Claude's tools from within the app.

This key is accepted only in managed settings, the ones your organization deploys, so a user or project settings file isn't a place for it. The desktop app is what reads it. The terminal CLI ignores the key altogether.